**Connectors that must be enabled in claude.ai's settings**

Some connectors need input that can be entered only in the settings of claude.ai. The Claude Platform's beta Connectors API cannot enable such a connector. The way forward is for an owner to enable it in claude.ai, an action that also approves the Connector Request. The API signals this case with HTTP status 400 and this error code:

```
error_code: "connector_requires_setup"
```